**Does the claude.ai test page for connector sign-up run against my test server?** I figured I wouldn't have to deploy anywhere real yet.

**Answer:** You do have to deploy first, and the target is the authorization server that your connector listing uses. Once that's done, open the Claude Console, go to the **Settings** tab of the OAuth app that your live server uses, and look for the connector under **Connectors**.

How you open the page depends on who is testing. For the account you use in the Console, click **Test sign-in** on the connector's row. For a different account, choose **Copy test link** from the row's menu and open that link as the other account. Connector sign-up is part of the signing in with Claude beta.